Prompt injection is untrusted content carrying instructions that steer an agent. In Claude Managed Agents (beta), an injection in repository files, fetched web content, third-party tool output or other untrusted input could use an allowed host to copy files out of a cloud sandbox. Two steps reduce the risk. Set the `bash` tool's permission policy to `always_ask` or `auto`. And if the environment specifies no `packages`, leave `allow_package_managers` at `false` and put only the hosts the agent needs in `allowed_hosts`.